**Before I prune plugins from our Claude Tag Bundles, how reversible is a removal?**

Only conditionally. The Claude Tag API (beta, Claude Enterprise organizations only) can restore a removed plugin when two things hold: your organization has no restriction on changes, and the plugin still meets the conditions for adding plugins. A plugin that an administrator set to `not_available` after it joined the Bundle, for instance, would be refused on the way back in.

Getting past that can mean clearing the plugin's `not_available` settings or its group settings, which can make the plugin available to more members. Write those settings down before clearing them, add the plugin back to every Bundle that needs it, and then restore them.